# How to add a BM25 store to a RAG pipeline in Python

This procedure follows Anthropic's Claude with Google Cloud's Vertex AI course. It adds lexical search, meaning text search for exact terms, to a retrieval-augmented generation (RAG) pipeline that already has a semantic search system. The algorithm is BM25 (Best Match 25), a popular choice for lexical search in RAG, and the course's implementation of it is the Python class `BM25Index`.

**Step 1: create the store.**

```python
store = BM25Index()
```

**Step 2: add your chunks.** Loop over `chunks`, the pieces of document text to be searched, and pass each one as a dictionary with a `"content"` key.

```python
for chunk in chunks:
    store.add_document({"content": chunk})
```

**Step 3: run a query.**

```python
results = store.search("What happened with INC-2023-Q4-011?", 3)
```

**Step 4: pair it with semantic search.** `BM25Index` exposes the same API as the course's semantic search system. Each has an `add_document()` method for loading content and a `search()` method for querying it, so the two are easy to use together.

With both systems working independently, the remaining job is the hybrid strategy. Send the user's question to semantic search and to BM25 in parallel, then merge the two result sets. The merged output is a single, more comprehensive set of results, with better coverage than relying on one search.